**Where the rules for a Claude Tag identity token live**

The place to enforce a Claude Tag identity token's values depends on what receives it. Writing a trust policy means the destination is an AWS role, and writing an attribute condition means it is a Google Cloud identity. Accepting the token as a JWT bearer grant is the job of an authorization server, while direct verification at a service you operate is the gateway approach. All four are connection types of Claude Tag's Federated agent access, which lets Claude present a signed token in place of a stored credential.